An organization that finds no policy violation in messages flagged by Anthropic can close the compliance review case from the command line by sending `{"determination": "no_violation"}`. The key travels as a bearer token, and the closed case can't be reopened afterward.

```bash
curl https://api.anthropic.com/v1/compliance/review/cases/$CASE_ID/respond \
    -H 'Content-Type: application/json' \
    -H 'anthropic-version: 2026-10-21' \
    -H "Authorization: Bearer $ANTHROPIC_API_KEY" \
    -d '{"determination": "no_violation"}'
```

This curl command calls the Claude API's beta Respond to Review Case endpoint. It sets `anthropic-version` and omits `anthropic-beta`, and the endpoint treats both headers as optional.